**My pagination loop on the artifacts analytics endpoint never gets a cursor. Is `next_page` broken?**

It is working as designed if your request has no `group_by[]`. On Get Artifact Activity, the Claude API's beta endpoint at `GET /v1/organizations/analytics/artifacts`, the ungrouped artifact-type cube (the breakdown by `artifact_type` and `is_shared`) is finite. It arrives complete in one response and is never paginated, so `next_page` is always null.

Pagination applies only to grouped queries, because `group_by[]` multiplies the cube. In that case, take the `next_page` value from the previous response and send it as the `page` query parameter on the next request. The cursor is opaque, so pass it back unchanged. `page` is valid only together with `group_by[]`, so leave it off ungrouped requests.